**A tester watched two paragraphs stream in from the Claude API, and then our logs showed a refusal for that same call. Logging bug?**

Probably not. Safety classifiers on the Claude API check responses as well as requests, so a refusal can end a response partway through. When you stream, that can happen after text is already on the user's screen. The HTTP status is still 200, and the refusal is marked by `stop_reason` set to `refusal`.

Streaming apps therefore need to handle streaming refusals in addition to the ordinary kind. The general rule for a refusal is to discard partial output and show the explanation or your own message, so your interface needs a way to deal with text it has already displayed.